**Q: Same Claude config, same prompt, reran the eval, different score. How much wobble is normal, and does it matter for cost tuning?**

Several points is possible from sampling alone. One recorded example on a small eval set swung about 8 points, ±6 across repeats. Your own figure needs measuring, and the time to do it is before you start walking through model and effort combinations.

There are two ways to get this noise bar: repeat runs of the incumbent (your current configuration), or pass@k computed over results files you already have. The number feeds two decisions: how much margin over the quality floor a pass needs, and the rule for promoting a candidate to incumbent. Without it, neither has a figure to work with.